**New to Claude Code here. I get that you can make custom subagents, but what kind of jobs do people build them for? A couple of concrete examples would help.**

Code review and documentation generation are two example workflows for custom Claude Code subagents. A subagent is an isolated assistant that does a delegated task in its own context window and returns a focused summary, so in either workflow the work happens separately and your main conversation receives just the information you need. You can create a custom subagent for code review or for documentation generation by asking Claude to write it.